**I'm browsing the `anthropics/anthropic-cli` repo. What's the `sandboxes/` folder for, and is it part of the same Go module as the CLI?**

The `sandboxes/` directory holds the pieces for running self-hosted sandboxes for Claude Managed Agents. It lives in the same repository as `ant`, the official Claude Platform CLI, but it is a separate Go module rather than part of the CLI's module.

It also has its own README, so look inside `sandboxes/` for information about those pieces. If you came to the repository for self-hosted sandbox support, that directory is the place to start reading.